**Coordinator plus several helper agents in one session: who gets to use the vault's MCP token?**

Vault credentials in a Claude Managed Agents (beta) multiagent session apply to every thread. A vault is the collection of an end user's credentials that you pass through `vault_ids` at session creation, and you pass it once for the whole session.

Which agents authenticate with a given MCP credential depends on their definitions. An agent whose own definition declares the matching MCP server, meaning the server at the credential's `mcp_server_url`, authenticates with that credential. Suppose one helper needs a Slack MCP server: declare that server in the helper's own agent definition, and it signs in with the Slack credential from the session's vault.